"Keep substance in the log; keep strategy and analysis elsewhere" is the rule for what a law school clinic writes down when recording a client contact in Anthropic's `legal-clinic` plugin. It accompanies a description of the log as a factual record of contact and not as legal work product. Both statements are made in the README for `client-comms/`, the folder where the Claude for Law School Clinics plugin stores one communication log per case.